**Allow sites: approving new sites from a plugin update**

**Allow sites** (or **Allow site**) allows all the new sites listed after a Claude Science plugin update. On Pro, Max, and Ultra plans, use claude.ai or the Claude desktop app and go to claude.ai/science or **Settings > Capabilities**. Select **Review** on the notice about new resources, then **Allow sites**. On Team and Enterprise plans, an Owner takes the same two steps from **Organization settings > Claude Science** or **Organization settings > Capabilities**.